**Q: My understanding is that a Mac app built on the Zoom Video SDK should track session state deliberately in its own code. Does the Zoom plugin for Claude agree?**

Yes. One of the two important notes in the plugin's macOS Video SDK skill reads: "Keep app-level session state management explicit." The advice is aimed at the macOS app's own handling of session state. In the skill's implementation path, the app has several session-related jobs: it joins the session, activates media controls, maps participant and media events to desktop windows and views, and safely handles leave, shutdown and resource cleanup. The skill is part of the partner-built Zoom plugin in the `anthropics/knowledge-work-plugins` GitHub repository.